To print status lines during Claude's reasoning and then the reply, a Python program opens a beta Messages API stream and branches on `event.type`, reading `event.thinking` or `event.text`:

```python
client = anthropic.Anthropic()

with client.beta.messages.stream(
    model="claude-opus-5-6",
    max_tokens=16000,
    betas=["thinking-display-titles-2026-12-01"],
    thinking={"type": "adaptive", "display": "titles"},
    messages=[{"role": "user", "content": "Plan a database migration in five steps."}],
) as stream:
    for event in stream:
        if event.type == "thinking":
            print(event.thinking, end="", flush=True)
        elif event.type == "text":
            print(event.text, end="", flush=True)
```

The `betas` entry and the `"display": "titles"` setting make the `event.thinking` strings from Claude Opus 5.6 thinking titles, a beta feature.